**Pattern 1: Basic Wrapper Structure**

Pattern 1, Basic Wrapper Structure, is the first C++/CLI pattern in the Zoom plugin's UI Integration Guide for Zoom Video SDK Windows (Anthropic's knowledge-work-plugins repository). Its goal is to expose a native C++ class to C#. A `public ref class`, the managed class that C# consumes, keeps a raw pointer to the native object. The `.h` file only forward-declares the native type, and native SDK headers are included in the `.cpp` file alone. This excerpt comes from `MyWrapper.h`:

```cpp
class NativeClass;  // Don't #include native headers here!

public ref class ManagedWrapper {
private:
    NativeClass* m_pNative;  // Raw pointer to native object
    bool m_disposed;
```